A list of changes is something to request from Claude whenever it is rewriting, simplifying or adapting supplied material. One added line in the prompt asks for what Claude changed and what it left out, and that list becomes the thing to review. In the Claude Cowork textbook example with Claude Opus 5.5, the teacher's prompt ends with "List the vocabulary you simplified for Level A," where Level A is the below-grade handout.